# Code review: limits for an unattended Claude Code job

The change under review configures a nightly, non-interactive Claude Code run.

```bash
export CLAUDE_CODE_MAX_RETRIES="50"
export CLAUDE_CODE_MAX_TURNS="unlimited"
export CLAUDE_CODE_MAX_WEB_SEARCHES_PER_SESSION="0"
export CLAUDE_CODE_MAX_SUBAGENTS_PER_SESSION="500"
export CLAUDE_CODE_MCP_STARTUP_WAIT_MS="0"
```

**Line 1.** Fifty retries won't happen. The default is 10, and `CLAUDE_CODE_MAX_RETRIES` is capped at 15 as of v2.1.186. For an unattended job that has to outlast a longer outage, use `CLAUDE_CODE_RETRY_WATCHDOG` instead, since as of v2.1.199 it raises the default and lifts the cap.

**Line 2.** This is a blocker. Claude Code rejects a `CLAUDE_CODE_MAX_TURNS` value that isn't a positive integer with an error at startup, rather than reading it as "no cap". Supply a number of agentic turns or drop the line. If the job also passes `--max-turns`, the flag wins.

**Line 3.** The WebSearch cap can't be disabled. Zero isn't a positive whole number, so it is ignored and the default of 200 calls applies. There is no upper bound, so set a larger number if needed (v2.1.212 or later). At the cap, further calls return a notice telling Claude to continue with what it has gathered and to say so in its answer.

**Line 4.** Delete it. Version 2.1.224 removed this variable, which had limited total Agent tool spawns per session (default 200, failing with `Subagent spawn limit reached`). It is a no-op now, although the concurrent subagent limit and the depth limit still apply.

**Line 5.** Confirm the intent. On v2.1.274 or later, `0` makes the first turn skip waiting for MCP servers that are still connecting, apart from those that keep their own wait regardless. A positive number of milliseconds replaces the default first-turn wait, and in a self-hosted environment the variable alters only the wait's length.